**Q: We switched on a few plugins for our members in claude.ai's admin area. I assumed that only affects the website. Does Claude Code ever see them?**

It does. When an administrator turns plugins on for members' claude.ai accounts from the plugins page in claude.ai's **Organization settings** (claude.ai/admin-settings/skills?tab=inventory), those plugins reach Claude Code as synced plugins.

That page is a different route from Claude Code's managed settings, the organization-wide policy in which the `extraKnownMarketplaces` and `enabledPlugins` keys tell Claude Code which plugins to install on each machine. The plugins page acts on members' claude.ai accounts, and the plugins enabled there carry through to Claude Code by syncing.